**Worked example: finding when a decision was made**

The README for Anthropic's Enterprise Search plugin walks through three invented workflows: finding a decision, catching up after time off with `/enterprise-search:digest --weekly`, and finding an expert from message history and doc authorship. This page follows the first one.

**The question**

```
/enterprise-search:search when did we decide to switch to Postgres?
```

**The searches.** One query goes to all connected tools simultaneously, after Claude has decomposed it into targeted searches. In the example, `~~chat` is searched in #engineering and #infrastructure for "postgres", "switch" and "decision". `~~email` is searched for threads with "postgres" in the subject, and `~~cloud storage` for docs mentioning database migration. The names with two tildes are the README's placeholders for tool categories. The plugin's `CONNECTORS.md` file is the place to look up an unfamiliar placeholder or to check which tools are connected.

**The result.** The findings come back as a single coherent answer with source attribution: "The decision was made March 3 in #infrastructure (link). Sarah's email on March 4 confirmed the timeline. The migration plan doc was updated March 5."

**The skill behind the answer.** Combining results from several tools is the job of the plugin's Knowledge Synthesis skill. It removes duplicated information across tools, attributes sources, scores confidence on the basis of freshness and authority, and summarizes result sets that are large. The sample answer shows the attribution: it points separately to a chat channel, an email and a document.